**Request capture as the first change in a preserved-thinking migration**

Request-body capture, the recording of the exact JSON an application sends to the Claude API, is the measurement channel for a preserved-thinking migration. That migration finds and fixes edits to earlier turns, which invalidate `thinking` blocks on models such as Claude Fable 5.1, Claude Opus 5.5 and Claude Haiku 5.5. If the application cannot capture its request bodies yet, adding the capture is the first change to make, because everything after it is measured through it.